These three Claude Code messages mean that it refused the request and didn't send your claude.ai login:

```text
Your organization's settings need an update. Ask your administrator to fix the API key helper configuration.
Couldn't load your organization's settings. Check your connection, then restart Claude Code.
Restart Claude Code to finish signing in.
```

For the first, ask your administrator to fix the API key helper configuration. For the second, check your connection and restart Claude Code, then tell your administrator if the message returns after the restart. For the third, restart Claude Code.